Log files from a 3D-printing farm pile up faster than anyone can read them. The farm's developer wants Claude to run shell commands over the logs and write a failure summary to a file, but she doesn't want those commands touching her own servers, and she doesn't want to host the loop that decides the next step.

Managed Agents, in beta on Claude Platform, covers both concerns. Every session, meaning one run of an agent, gets a container provisioned as its workspace. The agent's tools execute in that container: bash commands, file operations and code. The agent loop lives elsewhere, on Anthropic's orchestration layer.

She creates the agent once with `POST /v1/agents`, then calls `POST /v1/sessions` for each batch of logs. Her application sends user messages in and reads the events that the session streams back.